# Runbook: keys, tokens and credential export in Claude Code 2.1.332

Three changes in Claude Code 2.1.332, dated November 25, 2026, affected how credentials are entered, recognized and fetched. Operators of a self-hosted runner meet the first two, and anyone who uses `awsCredentialExport` meets the third.

## Entering the environment key

On macOS and Linux, run the setup command with no arguments:

```bash
claude self-hosted-runner setup
```

The release changed this form of the command to ask for the environment key in the terminal before Claude starts. The key is hidden as you paste it, so not seeing it on screen is expected. The change was made for those two operating systems and for the case where no arguments are given.

## Recognizing the runner's token

The self-hosted runner's `CLAUDE_CODE_OAUTH_TOKEN` gained a second possible prefix ending. Besides `oat01-`, the prefix can end in `oat02-`.

1. Search your proxy rules for `oat01-` and extend each match to cover `oat02-`.
2. Do the same in every log scrubber, meaning any rule that hides tokens in logs.
3. Make sure the whole value is masked.

## Waiting on AWS credentials

Before this version, `awsCredentialExport` could wait forever. Version 2.1.332 gave it a timeout of 10 minutes. An export that hangs now ends at that limit, so whatever you have configured there has to finish within 10 minutes.

Use `claude --version` to confirm that a machine has 2.1.332 or later before relying on these behaviors.